SDK tool helpers reached Anthropic's Python SDK and TypeScript SDK as a beta on September 17, 2025. Their purpose was to simplify how developers create and execute tools for Claude. The release had two parts. One was type-safe input validation for tools. The other was a tool runner, a helper that automated tool handling in conversations.